Moving a genealogy-chart builder from the command-line worker to Python code, a developer converts each flag into a keyword argument by swapping hyphens for underscores. One of them, meant to let the agent's file tools open scanned records outside the working folder, throws an exception.

The culprit is `unrestricted_paths`. The SDK helpers for self-hosted Claude Managed Agents, which run tools on your own machines, no longer accept this old option, and passing it raises. The mix-up is understandable: `ant beta:worker poll` still lists an `--unrestricted-paths` flag, which `ant beta:worker poll --help` describes.

On the SDK side, the replacement is to name the extra directories. Put the scans folder in `allowed_roots` on `AgentToolContext` (`allowedRoots` in TypeScript, `AllowedRoots` in Go), and `read`, `write`, `edit`, `glob` and `grep` can reach it alongside the working directory. That list governs the file tools only and does not constrain `bash`.